The component meta-ads is included in Meta Ads by OG, a Claude marketplace plugin for running Facebook Ads and Instagram ads from Claude. Its description begins "Meta Ads (Facebook and Instagram) with Opus Growth". The areas it names include campaigns, ad sets, ads, Instagram post ads, click-to-WhatsApp, Messenger and Instagram Direct ads, lead forms, audiences, pixels and conversions.